**Comparison: smoke test, workshop run and full sweep on tau2-bench**

The τ-bench setup guide (`TAU_BENCH_SETUP.md`) for Anthropic's "Picking the Right Model" workshop at Code with Claude describes three levels of running Sierra's tool-use benchmark. In each, an agent model converses with a simulated user played by another model.

| | Smoke test | Workshop run |
|---|---|---|
| `--domain` | `airline` | `airline` |
| `--agent-llm` | `anthropic/claude-haiku-4-5` | `anthropic/<MODEL_UNDER_TEST>` |
| `--user-llm` | `anthropic/claude-haiku-4-5` | `anthropic/claude-haiku-4-5` |
| `--num-tasks` | 1 | 20 |
| `--num-trials` | 1 | 1 |

**The smoke test** verifies the wiring before the workshop. A pass leads to the guide's next step, which is to open Claude Code in the `tau2-bench` directory and ask for the `eval-audit-and-sweep` skill to be run.

**The workshop run** is the command that the sweep wraps. Written on one line, it is:

```bash
tau2 run --domain airline --agent-llm anthropic/<MODEL_UNDER_TEST> --user-llm anthropic/claude-haiku-4-5 --num-tasks 20 --num-trials 1
```

Its two model flags are treated differently. The agent flag, `--agent-llm`, is swapped for each grid cell. The guide says to keep `--user-llm` fixed on Haiku so that the simulated user stays a constant.

**The full sweep** is the largest of the three and is carried out by the skill. Where the workshop command as written names one agent model and one trial, the skill assembles the complete model x thinking x effort grid and runs it over multiple trials. Its output is a set of three comparison plots, all built on pass rate: one against output tokens, one against cost and one against latency.